# Troubleshooting: skill content over a long Claude Code session

These entries cover how Claude Code treats a skill's `SKILL.md` instructions after you or Claude invoke the skill.

**A rule in the skill was applied once, though it was meant for the whole task.** Invocation places the rendered content in the conversation as one message, which stays across later turns, and Claude Code doesn't re-read the file on those turns. Check whether the rule is phrased as a one-time step and rewrite it as a standing instruction, for example "run the tests after every change".

**The instructions are still present, but permission prompts returned.** Persistence applies to the instructions and not to the `allowed-tools` grant, which pre-approves listed tools. In the main conversation, that grant clears when you send a message after the invoking turn ends.

**Claude invoked the skill again and only a short note appeared.** This is expected when the rendered content is identical to the copy in context. The note says the skill is already loaded.

**The skill's full text appears twice.** The rendered content differed on the second invocation, either because the arguments changed or because a dynamic context command, which inserts its output into the skill content, produced new output. Claude Code appends the full content in that case.

**A skill is shortened or gone after auto-compaction.** Auto-compaction summarizes the conversation to free context. Claude Code then re-attaches each skill's most recent invocation after the summary, keeping its first 5,000 tokens, within a shared budget of 25,000 tokens. The most recently invoked skills fill the budget first, so older ones can be dropped entirely when a session has invoked many.